While arranging a piece for school orchestra, a sheet-music assistant weighs instrument ranges and discards several keys in its thinking, without repeating all of that in its replies. The developer wants summaries written with that reasoning in view, using her own summarization wording.

The two kinds of compaction on the Claude API differ here. With on-demand compaction (beta `compact-2026-09-04`, `"compaction": {"type": "summarize"}`), the summarizer reads the whole conversation, earlier thinking included, whether or not custom `instructions` are supplied. Threshold compaction with custom instructions leaves earlier thinking out on models with preserved thinking, the models whose replayed thinking blocks are checked against the conversation before them.

On-demand compaction fits her goal. Her `instructions` can ask for rejected keys and the reasons. Since they replace the server's prompt entirely, they must also ask for text only and no tool call.